Ingrid is a staff engineer who already has Claude looking at pull requests. She wants it to take on a reviewer's role and to have a ceiling on the number of turns it takes.

For specialized use cases like hers, Claude Code Action (anthropics/claude-code-action) offers advanced mode control through the `claude_args` input, which fine-tunes behavior. The documented example pairs a short `prompt` with a multi-line `claude_args` value:

```yaml
- uses: anthropics/claude-code-action@v1
  with:
    prompt: "Review this PR"
    claude_args: |
      --max-turns 20
      --system-prompt "You are a code review specialist"
    anthropic_api_key: ${{ secrets.ANTHROPIC_API_KEY }}
```

Each argument sits on its own line: `--max-turns 20` and `--system-prompt "You are a code review specialist"`. Because `prompt` is present, the step runs in agent mode, the action's automation mode. The example is from docs/experimental.md, which notes that experimental features are unstable, not supported for production use, and may change or be removed at any time.